**Q: I'm pretty new to on-call, and honestly I'm nervous about acting on what Claude posts in our oncall-kit channel. How do I sanity-check a diagnosis quickly?**

ONBOARD.md in Anthropic's oncall-kit recommends two habits. First, click one evidence link before you act. Each claim in a diagnosis carries a link to the query, panel or diff behind it. When a claim has no link, it is labeled a hypothesis, and you should treat it as one.

Second, take the stated confidence level at face value. The guide says it is honest: "medium" means medium. If something looks off to you, read the diagnosis's "would change my mind" line, which tells you exactly what to check.